A short string such as `"telegram@claude-plugins-official"` can name a permitted channel plugin in Claude Code managed settings, with the plugin before the `@` and the marketplace after it. Claude Code reads it as equivalent to this object:

```json
{ "marketplace": "claude-plugins-official", "plugin": "telegram" }
```

Either form is a valid entry in the `allowedChannelPlugins` array, which controls the plugins that can push messages into sessions. Check versions before using the shorthand: it needs v2.1.267 or later, and on an older Claude Code a single string entry causes the whole value to be rejected.